The `meeting-sdk/linux` skill belongs to the partner-built Zoom plugin for Claude, kept in the GitHub repository anthropics/knowledge-work-plugins. It separates two Zoom SDKs by what each is for. The Zoom Meeting SDK for Linux joins meetings that already exist, acting as a bot. That bot is headless, meaning it has no UI, yet it shows up as a visible participant. The Zoom Video SDK has a different job, which is hosting custom video sessions. There the presence is a session participant, and a custom UI is optional.